A warehouse agent fills in web forms for shipments, but it must not touch the browser during the nightly stock count. The developer's first attempt returns the string "not now" from a hook, as if it were the call's result.

The browser toolset in the Anthropic Python and TypeScript SDKs (beta) has a proper refusal: `ToolError`. Inside an overridden `execute`, raise it in Python or throw it in TypeScript, and the call is refused.

For the warehouse, the driver subclass overrides `execute`, tests its own stock-count condition first, and raises `ToolError` when the count is underway. Otherwise it calls the parent's `execute` as usual. A test placed there runs after the URL policy, the file policy, and `confirm`.

Because overriding `execute` makes the SDK count every member (individual tool) as implemented, turn off with `configs` any that the driver can't serve.